Someone who wants Claude Code in their editor is not looking for a Claude Code plugin, which is a package of components such as skills and hooks that adds to Claude Code. Editor integration is handled separately. In VS Code, the tool for the job is the VS Code extension; in a JetBrains IDE, it is the JetBrains plugin.